**`inferenceVertexOAuthScopes`**

`inferenceVertexOAuthScopes` is a string key, available since Claude Desktop 1.2581.0, that overrides the Google OAuth scopes for in-app Google sign-in in Claude Desktop on 3P. Write the scopes as a space-separated list. Without an override, the default uses claude.api, or cloud-platform on Vertex AI (now named Google Cloud's Agent Platform). In the in-app configuration window the field is **Google OAuth scopes**, and leaving it empty keeps the default.